Team plan API credits, the pooled monthly Claude API credits on Claude Team, are sized by the seats on the plan at the start of each billing month. The first credit follows that rule as well. At $20 USD per Standard seat and $100 USD per Premium seat, three Standard and two Premium seats yield $260 USD. One more Premium seat brings the next month's credit to $360 USD. The pooled total is capped at $500 USD a month.